Hours of manual analysis would otherwise be needed to produce the insights that some school districts now receive automatically, Anthropic reports in a customer case study. Earlier detection of at-risk students, support strategies tailored to need, and patterns found across information that was previously disconnected are the benefits it lists for those districts. The tool credited is the Claude integration built by the education company Panorama.